The `ant` CLI, when used as a self-hosted worker for Claude Managed Agents (beta), handles SIGTERM and SIGINT on its own, so you configure nothing to make those signals cancel it. On either signal it does three things: it cancels any tool call in flight, posts an error result for that call, and marks the work item `stopped`. The work item is the queue entry through which the worker claimed the session.